**Code review: a turn loop for Claude Managed Agents (Python SDK, beta)**

Sessions in Claude Managed Agents are event-driven: the caller sends a user message and reads streamed events until the session goes idle. The submitted helper handles one such turn.

```python
with client.beta.sessions.events.stream(session_id) as stream:
    client.beta.sessions.events.send(
        session_id,
        events=[
            {
                "type": "user.message",
                "content": [{"type": "text", "text": user_text}],
            }
        ],
    )
    for event in stream:
        if event.type == "agent.message":
            for block in event.content:
                if block.type == "text":
                    print(block.text)
```

**What is right.** The stream is opened first and the `user.message` is sent inside it. Reply text comes from the text blocks of `agent.message` events.

**Blocking issue: nothing ends the loop.** Add a break on `session.status_idle`, and apply it to every idle reason. If the break depends on one expected reason, an unexpected stop_reason such as `requires_action` can leave the loop hanging. Break on `session.status_terminated` as well.

**Suggestion: surface memory activity.** This session has a memory store attached, a container of text files that appears under `/mnt/memory/` in the agent's environment. Its reads and writes can be seen in `agent.tool_use` events: check the `file_path` or `command` field of `input` for that path, and print `name` to show which tool ran.

Add these branches after the `agent.message` branch:

```python
        elif event.type == "agent.tool_use":
            inp = event.input or {}
            target = inp.get("file_path") or inp.get("command", "")
            if "/mnt/memory/" in str(target):
                print(f"[memory] {event.name}: {target}")
        elif event.type == "session.status_idle":
            break
        elif event.type == "session.status_terminated":
            break
```